**How do I hook up my Outlook.com account? I mostly use Claude on my iPhone.**

Start in Claude on the web, because that is where you choose a personal Microsoft account. The option is available on Free, Pro, Max, and Ultra plans.

1. Find Microsoft 365 in the list and click "Connect."
2. Choose "Personal account."
3. Sign in with that account when prompted.

You can go back to your phone afterward. Once Microsoft 365 is connected to your Claude account, the connection is usable in Claude for iOS and in Claude for Android as well. No administrator is involved for a personal account. Team and Enterprise plans don't show this option.